A coding agent built on Claude Opus 4.1 refactors repositories over many steps. So that users would not stare at a silent screen, its developer added a rule that makes the model announce its status at fixed intervals. That workaround is still in place as the team prepares to adopt Claude Opus 5.6.

Messages that the application compels in this way are forced status messages, and the Claude Opus 5.6 migration checklist says to replace them with progress updates. The item covers Messages API code coming from Claude Opus 4.6, Opus 4.5 or Opus 4.1, which includes this agent.

A neighboring step also applies to these starting models. If the product shows thinking or the text between tool calls, ask for summaries with `display` (`display_` in the Ruby SDK, `Display` in C# and Go).